Suppose an employee wants to show a Claude chat to an outside contractor and finds no way to make it public. That restriction belongs to the Team and Enterprise plans, where sharing by default reaches only fellow members of the organization. The route to someone external runs through an admin, who can permit users to invite specific people outside the organization.